# Package launchers and pinning in the Claude plugin directory

A *package launcher* is a command that downloads a package and runs it. The Claude plugin directory counts `npx`, `bunx`, `pnpm dlx`, `yarn dlx`, `uvx`, `pipx run` and `uv run` as launchers. A plugin can run packages from npm or PyPI if its organization has Verified status, and validation in the developer portal then checks how each one is pinned.

For npm, the requirement is an exact version, as in `npx -y <package>@1.2.3`; a range or `@latest` is not accepted. Python is stricter. The owner of a PyPI project can add files to a release after publishing it, so `uvx <package>==1.2.3` doesn't fix what runs. Python code must start with `uv run`, use `--locked` or `--frozen`, and come with a committed `uv.lock`. An unpinned package blocks with **Can’t confirm which code runs** or **Can’t confirm which Python code runs**.

Where the package runs also matters. Hooks, skills and scripts require a lockfile as well. For an MCP or LSP server's own `command`, a lockfile in the root of the plugin folder that pins every package is recommended. Without it, the report can show the warning **Installs code in a way the directory can’t check**, which doesn't prevent submission. Findings marked **Blocking** still do, for example a `node_modules` folder next to `package-lock.json`, or Git conflict marks in that lockfile.

The package source is checked too. A configuration file that sets a registry, index, proxy or other source, such as `.npmrc`, `bunfig.toml` or `uv.toml`, blocks a plugin that uses a launcher. In a plugin that runs a package install, it causes a reviewer hold titled **Install may use a custom registry or package source**.